**Our users never type a prompt to Claude. Do the Platform Zero Data Retention terms still apply to us?**

*New to this. Our product runs Claude behind the scenes, and people using it can't instruct the model at all.*

Possibly not, but Anthropic has to confirm it. End users are the people outside your company who use your product or service. When they can't direct or prompt the model, start by classifying each offering in your product. Once your Anthropic account team confirms that you have only non-promptable offerings, those offerings don't require the Platform Zero Data Retention terms. Bring three more questions to the account team: how the zero data retention (ZDR) eligibility check applies to you, how to separate your traffic, and how many user profiles you need.